**MCP server scopes in Claude Code: local, user and project**

The MCP (Model Context Protocol) server scopes were renamed in Claude Code 0.2.49 on April 2, 2025. The previous "project" scope became "local", and the "global" scope became "user". Version 0.2.50, also dated April 2, 2025, then introduced a new "project" scope, which let users add MCP servers to `.mcp.json` files and commit those files to their repository.